Building a skill in Claude Cowork with Claude's help begins with a few questions. A skill is a reusable playbook for one kind of work, so Claude asks what the skill should do, when it should trigger, what good output looks like, and what resources should inform it. The user should answer as specifically as possible and point at real examples of the work, real templates and real prior outputs.